The CloudFormation template and Terraform file that Anthropic prints in its documentation for Enterprise Frontier Safeguards (EFS) are reading copies. They belong to the Amazon S3 setup for a customer-held bucket, and they lay out the complete policy for each of the seven roles. Where Anthropic's AWS organization ID belongs, both files carry the stand-in value `o-xxxxxxxxxx`. That substitution is why neither one may be deployed. The version a customer actually runs comes from the Create in AWS step of the **Connect storage** dialog box.